**Q: Should I type the whole `us.anthropic.` Bedrock-style ID in front of model names myself? I'm new to self-hosted Claude Managed Agents.**

The server handles that part. With the `bedrock` provider, it puts a piece of text before each model ID, and `inference.model_id_prefix` (`CMA_INFERENCE__MODEL_ID_PREFIX`) holds that text.

Its default depends on which Amazon Bedrock API carries the calls. Normally it is `us.anthropic.`. If you set `inference.api: messages`, which selects the Claude in Amazon Bedrock (`bedrock-mantle`) endpoint, the default becomes `anthropic.`. Both defaults end in a dot. Set the prefix yourself when you need different text in front of every model ID. No provider other than `bedrock` uses the setting.